The origin of a stream decides how its final message is assembled in the Claude PHP SDK. Both cases use `MessageAccumulator`, which combines events into the complete message, but the factory method differs. A stream opened on the beta path, `$client->beta->messages`, needs `forBetaMessages()`, whereas one opened on `$client->messages` is paired with `forMessages()`.

```php
use Anthropic\Lib\Streaming\MessageAccumulator;

// $stream came from $client->beta->messages
$accumulator = MessageAccumulator::forBetaMessages();
foreach ($stream as $event) {
    $accumulator->accumulate($event);
}
```